**`toolPolicy` can't be set in a directory plugin's `.mcp.json`**

`toolPolicy`, the setting for tool permissions, is not available in the `.mcp.json` file of a plugin in `org-plugins/`, the system-wide organization plugins directory of Claude Desktop on 3P. That file lists the plugin's MCP servers, but it can't carry a `toolPolicy`. Administrators set tool permissions for those servers in the organization's managed configuration.